Anthropic's Gumroad case study reports effects of Claude that go beyond productivity. Gumroad has seen increased job satisfaction as team members expand their skills and contribute more directly to product development. For the creators who use the e-commerce platform, the study says, this translates into a more responsive platform that evolves to meet their needs and enhances their ability to monetize their creative work.